OpusClip's B2B revenue team, which builds its go-to-market tools with Claude Code, was actively building toward three proactive agent use cases at the time of Anthropic's case study on the company. The first is an agent that triages inbound campaign replies. The second is a pre-call research agent. The third is an account-health watcher for CSMs, or customer success managers. Proactive here means the agents run continuously instead of waiting for a slash command or a scheduled report.